**Does a message with nothing but tool output count as the "next user message" for `clear_at`? And who does the clearing, me or Anthropic's side?**

It counts. A turn-scoped system message, sent with `clear_at: "next_user_message"` and the beta header `mid-conversation-system-clear-at-2026-08-21`, is cleared at the next user message, even one that holds only `tool_result` blocks. The Claude API does the clearing, and Claude stops reading the reminder from then on.

Your code leaves the history alone. Every reminder stays in `messages` on later requests, whether it has cleared or not. On models with preserved thinking, removing or rewording a reminder makes the thinking after it invalid. The exception is a reminder holding something that you must remove, such as a secret.